The portal-generated setup for a cloud account link has two rules attached. Run it exactly as Anthropic's Verification Portal displays it, with no edits, and run it in the account whose ID you entered. The reason is that verification checks for precisely that setup. The rules are the same for an AWS account, a Google Cloud project, and an Azure subscription.